To give a whole workspace access to an approved Agent Skill, an organization uploads it through the Skills API at `/v1/skills`. Sharing follows different rules on Claude Models on Google Cloud (Anthropic managed). The team should also record what the Skill is for, who owns it, and which version is deployed. That record lives in an internal registry maintained by the organization, and the upload and the entry together form the deploy step of the Skill lifecycle.